**How to run Claude for Teachers as a school or district administrator**

A school or district that adopts Claude for Teachers does so through a free Claude Enterprise organization, which the district owns and manages and in which teachers are members. An authorized administrator sets it up.

1. **Accept the terms.** The district accepts the K-12 terms and the data processing agreement once for everyone. A public school, district or charter school also accepts the US K-12 Public Sector Addendum. Under it, for example, your state's law governs, and arbitration and indemnification don't apply when state law prohibits them. The addendum changes nothing about how student data is handled.
2. **Have teachers use the district login.** They join through single sign-on instead of creating their own accounts.
3. **Know the effect of verifying your email domain.** Once it is verified, new personal Claude accounts can't be created with a district email address.
4. **Set what teachers can use.** Admins choose the available features, models and connectors, and they manage members and roles.
5. **Decide on access to content.** The district's primary owner can turn on the Compliance API and use it to read or delete any member's chats, files and projects.
6. **Plan for deletion and departure.** Teachers can delete their own chats from their dashboard at any time. If the district leaves Claude, it can request its data and Anthropic returns it. Anthropic deletes its own copies within 30 days, except where the law requires retention.